**A very long answer and a header that does not apply**

An exam-prep company wants a 250k-token question bank generated in one response. A developer found the header `output-300k-2026-03-24` in a colleague's batch job and plans to reuse it with Claude Opus 5.6.

That plan has a gap. Claude Opus 5.6 can output up to 128K tokens on the synchronous Messages API. The `output-300k-2026-03-24` beta header allows up to 300k output tokens only on the Message Batches API, and the supported models are:

- Claude Opus 5.5, Opus 5, Opus 4.8, Opus 4.7 and Opus 4.6
- Claude Sonnet 5.5, Sonnet 5 and Sonnet 4.6
- Claude Haiku 5.5

Claude Opus 5.6 is not among them. The developer can either keep `claude-opus-5-6` and split the bank into requests that each stay within 128K tokens, or send a batch with the beta header to one of the listed models.